Halfway through checking 200 rental listings, a property-management agent's script logs an error on listing 140, tries listing 141, and soon afterward is gone. The developer suspects a crash.

The session runs on Claude Managed Agents (beta, header `managed-agents-2026-04-01`) with async tools and a session budget, which caps what the session spends. The pattern matches what happens at that cap. New calls no longer run, and the first new call that a script makes returns an error to the script. That was listing 140.

Listing 141 decided the rest. When a script makes another call after the error, the server ends the script. It does so once the script's open calls have results, which explains the short gap. Retrying doesn't help at the cap: the second call doesn't run either, and it leads to the script being ended.